The inventory program at Henrik's marine supply store is old and obscure. It appears neither in the Claude connector directory nor on Zapier, but it can email a report every night. He only needs stock numbers once each morning.

That nightly email is enough. The build-connector skill in Anthropic's Small Business plugin turns to a scheduled export when a tool is missing from both places but can email or drop a file on a schedule. Setup has three steps:

1. Configure the export in the originating system, daily, to a specific address.
2. Watch that inbox for the file.
3. Parse and use it.

The skill calls this path underrated: there are no tokens to expire, no rate limits and no API changes. For a once-daily need it is often strictly better than a live integration. Its main weakness is latency, and it fails quietly if the file stops arriving.